Sensor exports from twelve greenhouses land in a folder each night, and an agritech developer's agent is supposed to flag unusual readings. By the ninth file, its context is crowded with raw rows from the first eight, and the files are handled strictly one after another.

A multiagent session in Claude Managed Agents (beta) addresses both symptoms. The coordinator agent delegates each greenhouse to a subagent, and each delegated piece runs in its own thread with a fresh context window. The threads run in parallel in the same container, so they all see the export folder on the shared filesystem.

What returns to the coordinator is only each subagent's report. The thousands of rows stay in the subagent threads, the coordinator's context stays small, and it has room to compare twelve short reports and write the nightly summary.